Upgrade day is approaching for a theater company's box-office agents, and the administrator is listing what has to move to the new stack. Months ago he made the server accept a mail relay whose certificate comes from a private certificate authority.

That trust needs attention at every upgrade of self-hosted Claude Managed Agents on Docker Compose. Before starting the new stack, he copies `ca.pem`, the certificate file kept beside `docker-compose.yml`, and repeats the `docker-compose.yml` edits. Those edits are uncommenting the mount to `/etc/cma-server/ca.pem` and, if the `cma-server` service has its own `volumes:` list, adding the mount there too.

The order is the point to write down: copy the file and redo the edits first, then start the new stack. Risk detection email needs an SMTP certificate that the server trusts.